Setting clues for a science-themed crossword, a puzzle publisher's tool asks the Claude API for hints about lab vocabulary and gets turned down on an innocent entry. For now an editor writes the missing clues by hand, and the developer wants them filled automatically.

A benign request that Claude declined can be retried on another model. Claude Platform offers three routes to that retry:

- **Server-side fallback**
- **Client-side fallback**
- **The developer's own code**, which detects the refusal, sends the request to a second model, and keeps the conversation there

A refusal is recognized by `stop_reason` being `refusal` on a 200 response. The automated routes have limits: server-side fallback never retries certain refusal categories, and the client-side middleware handles only calls to the beta Messages methods.